**My sandbox nodes are tainted `NoSchedule` for self-hosted Claude Managed Agents under `runc`. If the taint repels pods, how do the sandbox pods get on?**

The `scheduling` block of the `runc` RuntimeClass handles that. Its single toleration matches the taint `cma.anthropic.com/sandbox-node=true:NoSchedule`, and its `nodeSelector` matches the label `cma.anthropic.com/sandbox-node=true` that each sandbox node also carries:

```yaml
scheduling:
  nodeSelector:
    cma.anthropic.com/sandbox-node: "true"
  tolerations:
    - key: cma.anthropic.com/sandbox-node
      operator: Equal
      value: "true"
      effect: NoSchedule
```

A RuntimeClass is the Kubernetes object that selects both the runtime and the nodes for sandbox pods. Keep the block whole in `runc.yaml`: without it, sandboxes under `runc`, the standard container runtime, can run beside your other workloads.